Binti's AI tools, which are powered by Claude, shortened the time social workers need to write home visit reports, according to the workers who use them. Anthropic's customer case study on the child welfare technology company says those social workers reported a 50% reduction in writing time, from 3-4 hours to under 2 hours. Some of them saw time savings as high as 75%.